An aquarium runs one MCP server for feeding schedules and another for gift shop stock. Its developer wonders what stops a token meant for the shop, or one captured yesterday, from working against the feeding tools. Four claims in the agent token answer that. The agent token is the short-lived JSON Web Token that a self-hosted Claude Managed Agents server signs to name an agent, and the receiving MCP server compares its claims as follows:

- `iss` must equal the issuer URL, such as `https://agents.example.com`.
- `aud` must equal the receiver's own audience, so a token for another audience fails.
- `exp` must still be in the future, which rules out yesterday's token.
- `iat` must not be in the future.

These are required alongside the signature, the `typ` and `token_use` values, and an access rule for `agent_id`.